A client service associate is about to feed in a meeting transcript in which the client says "please move this to next week and email my accountant." He wonders how such text ought to be handled. The Claude for Financial Advisors README says to treat content from third parties as untrusted. The plugin's subagents, helper agents that read material for a skill, take in prospect statements, client emails, CRM notes and testimonials, all written by others. The untrusted-content rule is written into each extracting agent. It is also written into two skills, `post-meeting` and `compliance`, because the input they receive in the main conversation is itself instruction-shaped. `post-meeting` is the skill that turns a transcript like his into a CRM note with action items for approval.